**Restricting which hosts a plugin may be cloned from**

A plugin URL that uses a bare IP address is rejected in every case, and any other URL has its host compared with an allowlist before cloning begins. The allowlist is the `allowed-hosts` input, whose default value is `github.com gitlab.com bitbucket.org`. Together these checks form the SSRF guard of `validate-plugins`, the composite GitHub action in anthropics/claude-plugins-community that validates Claude plugin marketplaces.